An engineer notices that the credential a worker uses to poll its queue was pasted into a shared chat channel. In Claude Managed Agents self-hosted sandboxes, the next step falls to that engineer's team: rotate the key, since fast revocation of a leaked one is something Anthropic is unable to do. The replacement should live in a secrets manager. The credential in question is the environment key, `ANTHROPIC_ENVIRONMENT_KEY` (format `sk-ant-oat01-...`), and guarding and rotating it are customer duties.